Between 5 and 9 people is the team size that Anthropic's human-resources plugin treats as healthy when it helps with organizational design. Below 4 members, its benchmark warns that a team is lonely, and above 12 members it warns that the team becomes hard to manage. The skill holding these team size numbers is org-planning, whose file in anthropics/knowledge-work-plugins is `human-resources/skills/org-planning/SKILL.md`.